# Decision Guide: People and Access for Revenue Accelerator Teams

The Teams tag of the Zoom Revenue Accelerator API contains 18 operations, according to the inventory in the partner-built Zoom plugin of anthropics/knowledge-work-plugins. The questions below lead to the right one. All paths are relative to `https://api.zoom.us/v2`.

**Do you need a list of the account's teams?** Call `GET /zra/teams` (`ListTeams`), with the plural "teams". The older `GET /iq/teams` (`ListAccountTeamsDeprecated`) is marked Deprecated, the only Teams operation with that label. Every remaining team operation starts from the singular `/zra/team`.

**Are you working with managers?** Use `/zra/team/{teamId}/team_managers`. Choose GET to list them (`ListTeamManagers`), POST to assign them (`AssignTeamManagers`) or DELETE to unassign them (`UnassignTeamManagers`).

**Are you working with members?** The path is `/zra/team/{teamId}/team_members`, and the methods match those for managers. `ListTeamMembers` is the GET, `AssignTeamMembers` is the POST and `UnassignTeamMembers` is the DELETE.

**Is the change about additional access between teams?** Direction decides the path.

- For access to the current team, use `/zra/team/{teamId}/access/granted-from`. A POST grants additional access (`AddSharedFromTeams`), and a DELETE removes it (`DeleteSharedFromTeams`).
- For target teams, use `/zra/team/{teamId}/access/granted-to`. A POST grants additional access to target teams (`AddSharedToTeams`), and a DELETE removes additional access from them (`DeleteSharedToTeams`).

Two details help when typing these paths. The access segments use hyphens (`granted-from`, `granted-to`), while the people segments use underscores (`team_managers`, `team_members`). The access paths also list only POST and DELETE, whereas the manager and member paths add a GET.